**Q: Datadog seems to have two endpoints for pulling metric values over time. How do they differ?**

The `datadog-api` skill's endpoint reference, in Anthropic's claude-tag-plugins repository, lists both. `GET /api/v1/query` takes three parameters: `from` and `to` in unix seconds, and `query` in Datadog's metric syntax. The newer `POST /api/v2/query/timeseries` takes `from` and `to` in milliseconds inside a `timeseries_request` body, and it accepts multiple queries and formulas in one call:

```
{"data":{"type":"timeseries_request","attributes":{
  "from":<ms>,"to":<ms>,
  "queries":[{"data_source":"metrics","name":"a","query":"avg:..."}],
  "formulas":[{"formula":"a"}]}}}
```

Every v2 query needs a `name`, which the `formulas[]` array references. To pass a query straight through, use `{"formula":"<name>"}`, as `{"formula":"a"}` does above.